Edit the schema or wait? When the Claude API rejects a structured outputs schema, editing is required: take out features that aren't supported and whichever nonstandard keyword the message mentions, or let an SDK helper transform unsupported constraints, which most helpers can do. That case is a 400 error. Trying again later is right when the failure comes before Claude runs, possibly during compilation of a JSON output schema, and those errors are 429 and 529.